**`tools.custom.permission_policy`**

This is the permission policy of a custom tool on `anthropic_beta_bedrock_agent`, the Anthropic Terraform provider's resource for a Managed Agents agent on Amazon Bedrock. The server evaluates it for each call, and the decision is in `evaluated_permission` on the call's `agent.custom_tool_use` event. Its optional nested attributes are `always_allow`, `always_ask` and `auto`. The default is `always_allow`.

```terraform
tools = [{
  custom = {
    name              = "lookup_order"
    permission_policy = { always_ask = {} }
  }
}]
```